For a catering company's menu-planning agent, a developer sketched a loop that connects to the internal recipe server, makes one call and disconnects, again and again. The tools are already declared on the agent, and the remaining job is to serve them.

Claude Managed Agents (beta) has a simpler shape for a self-hosted sandbox. Use `EnvironmentWorker`, the SDK class that runs tools inside your sandbox. It ships only in the Python, TypeScript and Go SDKs, so the serving code should be in one of those. At startup, connect to the same Model Context Protocol (MCP) server whose tools were declared as custom tools. Then hold a single MCP session open for as long as the worker lives, and the worker forwards each allowed call over it.

The `ant` CLI worker is not an alternative, because it cannot register a custom tool implementation.